**Building a user message for Claude in C# after upgrading to 13.0.0**

With `Anthropic` 13.0.0, the first C# SDK version on API version `2026-10-21`, the class you construct determines a message's role. A user turn can be written as `new UserMessageParam("Hello, Claude")` or with an initializer:

```csharp
Messages = [new UserMessageParam { Content = "Hello, Claude" }],
```

No cast is needed, because the conversion to the union type is implicit. The v12 form, `new() { Role = Role.User, Content = "Hello, Claude" }`, relied on a `Role` enum that was removed from both `Anthropic.Models.Messages` and `Anthropic.Models.Beta.Messages`. The unions that accept these role classes are `MessageParam` and, in beta, `BetaMessageParam`.